Forgetting the beta header is one way to get the `fallbacks` field rejected: server-side fallback, Claude's beta for retrying refusals on other models, needs an accepted beta, and `server-side-fallback-2026-07-01` is the one to send. Calling a platform that doesn't accept the field is another way, and the answer then is client-side fallback. In both situations the response is a 400 `invalid_request_error` reading "fallbacks: Extra inputs are not permitted".